**`anthropic-beta` and `anthropic-version` values for archiving a vault**

The `anthropic-beta` and `anthropic-version` headers appear in every documented example of the Claude API's beta Archive a Vault endpoint, which archives a vault of credentials that agents use during sessions. The examples set them as follows:

```
anthropic-beta: managed-agents-2026-04-01
anthropic-version: 2026-10-21
```

The values are identical in the examples for `api.anthropic.com`, Claude Platform on AWS and Google Cloud (Anthropic managed). The endpoint lists both headers as optional.